**We expected client-side middleware that retries refused Claude requests on another model. What's the Rust equivalent, and what if our platform lacks it?**

The Claude API Rust SDK (in beta) ships no refusal fallback middleware. Use server-side `fallbacks` instead, a beta feature set on the beta `MessageCreateParams`:

```rust
use anthropic::types::beta::messages::{BetaFallbacksParam, BetaMessageParam, MessageCreateParams};

let params = MessageCreateParams::new(
    "claude-opus-5-6",
    [BetaMessageParam::user("Summarize this support ticket.")],
    16000,
)
.add_beta("server-side-fallback-2026-07-01")
.fallbacks(BetaFallbacksParam::Default);
let message = client.beta().messages().create(params).await?;
```

Both chained calls are needed, since setting the field doesn't add the beta header. On a platform that has no server-side fallbacks, the retry is your job: when a request is refused, send it again to the fallback model from your own code.